Which requests can safely be replayed with no output? A developer building a wine-pairing agent for restaurants on Claude Fable 5.2 is writing a check to run before each idle-time ping that stops the stored wine list from expiring.

That ping is a prompt cache keep-alive: the previous request re-sent with `max_tokens: 0` to refresh a 5-minute entry. On Claude Fable 5.2, Claude Fable 5.1 and the Mythos counterparts, three rejected combinations can arise:

- `stream: true`: send the keep-alive with `stream` off.
- Structured outputs (`output_config.format`): use the 1-hour lifetime, `"ttl": "1h"`, instead.
- Message Batches: use the 1-hour lifetime here too.

The check can skip forced `tool_choice` and `thinking.type: "enabled"`. Both are already 400 errors on these models, so a previous request that succeeded never contains them.